Nadia runs legal operations for a hotel chain and has been asked to pull up the analysis of a demand letter that a colleague triaged last week. She needs to know where the file is and what it holds.

The `/demand-received` skill, from the litigation-legal plugin in Anthropic's claude-for-legal repository, writes its triage to this path, where `[slug]` is the short identifier for that demand:

```
~/.claude/plugins/config/claude-for-legal/litigation-legal/inbound/[slug]/triage.md
```

The template opens with a work-product header that is set by the plugin config and differs by role. After a privilege warning and basic receipt details, it covers the demand, the facts alleged, the legal basis cited, the threats or next steps the sender states, the portfolio cross-check, the merit assessment, the response options, the deadlines and the immediate actions.